Seeing code where a working page used to be, and nothing beyond an overview and a set of files, is expected when opening certain design systems in Claude. The files themselves are unchanged, and Claude is able to use the design system immediately. This is how a design system looks after it has been moved from standalone Claude Design to Claude.